Rafael is reviewing a storefront assistant for a garden-supply retailer. He has read how the agent chooses what to remember and now wants to learn how long memories last, how they are removed, and how memory is switched on or off. He finds no separate merchant version of those rules.

For the reference merchant agent in Anthropic's anthropics/commerce-agents repository, those parts follow shared rules. The memory write filter, retention, delete, purge and the `enable_memory` setting are all in that group. The commerce-merchant-operations skill, which describes the merchant agent in the commerce-builder plugin for Claude Code, points to the commerce-trust-safety skill for them, so that is where Rafael should read next. What commerce-merchant-operations spells out itself is the memory key, `merchant_id`, and the extraction prompt in `merchant_agent/memory.py`.